**Compaction versus a clean restart when the context window is cleared: what would tip the choice toward restarting?**

The deciding factor is how well the model can rebuild its picture of the project from disk. Claude's latest models are extremely effective at discovering state from the local filesystem, so in some cases a brand new context window is a better choice than compacting the old one. They also perform especially well at using git to track state across multiple sessions, and git supplies a log of finished work plus restorable checkpoints.

This is a case-by-case option, and a restart won't win every time. When you do start fresh, be prescriptive about the first steps, for example by telling Claude to review its progress notes, its test-tracking file, and the git logs.